A file system can be complex, with files scattered across many directories, and a search that covers fewer directories finishes sooner. Claude gets this focused search when it works with a Model Context Protocol (MCP) server whose accessible folders have been defined, because it confines its looking to the approved directories. MCP's name for those approved locations is roots, and quicker file discovery is one of their key benefits.